**Four mistaken assumptions about Claude Managed Agents, corrected**

New users of Claude Managed Agents sometimes plan extra work because of a belief that does not hold. The four below concern skills and dynamic workflows, the feature in which an agent runs many agents in phases.

**"A skill must be uploaded before an agent can use it."** Uploading is one route. The other is to keep skills in the codebase and let Claude Managed Agents load them from a GitHub repository.

**"Skills in a repository can sit in any folder."** Discovery looks in one place, the `.claude/skills` directory at the root of the repository. A team that stores its skills under `tools/agent/skills` has to move them to the root-level directory. Discovery happens when the session starts, so the skills should be in place by then.

**"Our team has to ask for dynamic workflows."** The feature is on for every team. What remains is configuration on the agent, the persisted object that each session references:

```json
{
  "multiagent": {
    "type": "multiagent_20261001",
    "workflows": {"type": "enabled"}
  }
}
```

With this setting the agent can carry out a workflow run, which is one execution of a workflow, and that run takes place in the background.

**"An agent gets either a roster or workflows, never both."** The two can be combined. A team that already coordinates a roster of agents can enable `workflows` as well, and the shape `multiagent: {type: "multiagent_20261001", subagents: {...}, workflows: {type: "enabled"}}` carries `subagents` and `workflows` side by side in a single object.